**Best idempotency key for Claude Managed Agents webhooks: the `webhook-id` header or something in the body?**

Either one works, because they hold the same value. The `webhook-id` header equals the payload's top-level `event.id` (for example `whe_...`).

That ID is unique for each event rather than for each delivery. A Claude Managed Agents webhook endpoint (beta) can receive the same event more than once, and every attempt carries the identical `event.id`. Record the IDs you have handled. If one shows up again, it's a retry and you can discard it.

Take care to use the top-level `id`. The `data.id` field is a different value that identifies the resource, such as a session, that the event is about.